The network at a game studio's backend is flaky, and the developer treats every network error during token renewal alike by freezing that customer. Some of those customers are frozen although the request never got out.

With Linked billing (Claude Platform OAuth, beta), which gives each customer their own OAuth tokens, what matters is whether the refresh token could have reached `auth.claude.com`. Anthropic's Python refresh sample marks the record on hold before sending, then separates two cases on the first request:

```python
try:
    response = httpx2.post(TOKEN_URL, json=request, timeout=REQUEST_TIMEOUT)
    ...
except (httpx2.ConnectError, httpx2.ConnectTimeout):
    save_tokens(connection_id, tokens)  # original tokens: hold comes off
    raise
except httpx2.TransportError:
    lost = True
```

A failed or timed-out connection means that the token never left the process, so the sample restores the original record and re-raises, and the refresh can be sent later. Any other `httpx2.TransportError` counts as a lost refresh, one that might have taken effect.